**We don't use prompt caching. Would fallback credit still cut our bill?**

*Short prompts, one-shot requests, occasional refusals that we retry on another Claude model.*

Not through the discount itself. Fallback credit, a Messages API beta enabled with `fallback-credit-2026-07-01`, covers only the tokens that the refused request read from the prompt cache. On the retry, those tokens are billed at the cache read price instead of the write price. If the first model read nothing from its cache, there's nothing to credit. The refusal and all of the retry's other tokens, including output, are billed as usual.

The discount suits long cached conversations or system prompts. Separately, when `fallback_has_prefill_claim` is `true`, the token can let the second model finish a partial answer.